**Q: I think Anthropic's life sciences guide wants AI policies to ban specific uses outright, not merely describe good ones. Do I have that right? And how does it differ from access control?**

You have it right. In the governance framework of Anthropic's Enterprise AI Transformation Guide for Life Sciences, usage guidelines clarify acceptable applications and explicitly prohibit problematic ones. Its examples are putting confidential IP or patient data into public AI models, and making consequential decisions without human review. Access controls are a separate component. They determine who can use AI systems and what data those people can reach, through role-based permissions aligned to responsibilities and to data sensitivity.